`pptx`, `xlsx`, `docx` and `pdf` identify Anthropic's four pre-built Agent Skills, all available for immediate use. PowerPoint (`pptx`) creates presentations, edits slides and analyzes presentation content. Excel (`xlsx`) creates spreadsheets, analyzes data and generates reports with charts. Word (`docx`) creates documents, edits content and formats text. PDF (`pdf`) generates formatted PDF documents and reports. They are offered on claude.ai, the Claude API and some cloud platforms, but not in Claude Code. In the Messages API, list each Skill's `type` and `skill_id` in `container.skills` and include the code execution tool.